**New here. I added the Horoshop plugin from MakeBox and got a connector error. How do I find out whether my store is even hooked up?**

Use the `connect-horoshop` skill. According to the Claude marketplace listing for Store Manager for Horoshop by MakeBox, this skill checks two things: that the plugin is active and that your Horoshop (Хорошоп) store is connected. It also explains how to add a store connection or replace an existing one, and what a connector error means, which covers your situation. The connector included with the plugin is called Makebox Horoshop, and it connects to ua.makebox.ai.